**What an MCP server should tell a client it turns away**

When a protected Model Context Protocol (MCP) server answers `401` or `403`, its challenge should be complete. All scopes required by the operation are named together in that one response. One scope stays out: the server has no need for refresh tokens, so `offline_access` appears neither in challenges nor in the advertised `scopes_supported`. As far as your SDK permits, the two items each challenge should carry are `resource_metadata` and `scope`.